An engineer at a streaming media company wants her deployment to fetch its own credentials when it connects Claude to private catalog tools. Before opening a ticket with the identity team, she needs to know exactly what to ask for.

She is setting up programmatic access for MCP tunnels on Claude Platform, a research preview on the Claude API that connects a workspace to private Model Context Protocol (MCP) servers. Programmatic access uses Workload Identity Federation so that the tunnel stack can authenticate to the Tunnels API with short-lived tokens. It has three requirements: permission to manage federation rules, a registered OIDC (OpenID Connect) issuer, and a federation rule that carries this scope:

```
workspace:manage_tunnels
```

Her ticket should cover all three items. If they cannot be arranged, manual authentication with static credentials is the other option.